# The life of one plugin upload, from zip file to members

Follow a single archive through the Plugins API, which manages plugins for Claude Enterprise organizations. The target is an organization-owned plugin in a `manual` marketplace.

**Departure.** A Python script sends the archive to `POST /v1/organizations/plugins/{plugin_id}/versions`. The Enterprise Admin API key carries `write:plugins`, the scope for this method; `GET` on the same path lists the history with `read:plugins`.

```python
client = anthropic.Anthropic()

with open("dist/sales-toolkit.zip", "rb") as archive:
    version = client.organization.plugins.versions.create(
        "plugin_01Hq3vX8kZcN2mB7pR4tY9wL",
        files=[archive],
        release_notes="Adds the call-prep command.",
    )

print(f"id: {version.id}")
```

**A possible wait.** If another upload to this plugin is still running, or someone's change of the served version is, the request returns `409` without an `error_code`. The script tries again shortly.

**Storage.** The files become a plugin version, a snapshot that never changes afterward. The call returns that version with its own `display_name`, `description`, `manifest_version`, `content_scan`, `components` and `reach`. These are the same field names that the plugin object uses for whichever version it serves, but the values here belong to the new upload.

**The fork.** What happens next depends on whether the plugin is pinned, meaning held to a chosen version.

- On a pinned plugin, the new version stays in storage. Members do not get it until someone chooses it as the served version.
- On an unpinned plugin, the version is normally served as soon as it is stored. This path has a risk: when content scanning is on, members can lose the plugin.